"The page looks right. How do I get it to my study group?" A biology student has just built a web page of revision notes in a conversation with Claude and wants to send his classmates something they can click.

The Build Once AI Pages plugin in the Claude marketplace includes a skill for this, named publish-and-host. By its description, the skill publishes and hosts a web page made in the conversation. The page goes online at its own Build Once address in one step, ready to share with a link. The description says to use the skill when someone asks to publish, so with the plugin added, the student asks in that same conversation for the notes page to be published and then passes the link to his group.